**Where Terraform-created agents live, and for how long**

An agent, vault or memory store that Terraform creates for Claude Managed Agents doesn't need recreating for each session: it's made once and outlasts sessions. It lives in whichever workspace the Anthropic Terraform provider is acting in. The types to declare are `anthropic_beta_agent` for agents, `anthropic_beta_deployment` for deployments, `anthropic_beta_environment` for environments and `anthropic_skill` for skills. Vaults use `anthropic_beta_vault` and `anthropic_beta_vault_credential`, while agent memory uses `anthropic_beta_memory_store` and `anthropic_beta_memory`.